**Key type and user removal**

Key type determines what happens to a Claude Platform API key when a user is removed from an organization, which the Admin API can do as part of managing members.

| Key type | After the user is removed |
| --- | --- |
| Personal key | Stops working |
| Service account key | Keeps working, even if the removed user created it; it stops if its service account is archived |
| Workspace API key | Keeps working |
| Key in the Claude Code workspace | Stops working, because it is bound to the member who created it |